Twelve tools now hang off a gym chain's member assistant on the Claude API: class booking, membership freezes, trainer schedules, locker rentals and so on. A typical member message needs one or two of them. The developer wonders whether the list has grown enough to stop sending everything up front.

It has. Tool search is worth adding once an agent has 10 or more tools, or once its baseline context usage becomes noticeable; either condition is reason enough. It fits best when most tools aren't needed every turn, which describes this assistant.

To adopt it, the developer marks tools with `defer_loading: true` and adds a tool search tool, so Claude discovers definitions on demand. Looking up a tool costs one extra turn of latency. An assistant that used nearly all its tools on each turn would be a weaker match.